`search_result_index`, `start_block_index` and `end_block_index` can be read together in a two-source Claude Messages API conversation with `claude-opus-5-6`. The first user message supplies a `search_result` whose `source` is "https://docs.company.com/overview". A later `tool_result` supplies one whose `source` is "https://docs.company.com/pricing".

| Cited `source` | `search_result_index` | `start_block_index` | `end_block_index` |
| --- | --- | --- | --- |
| https://docs.company.com/overview | 0 | 0 | 1 |
| https://docs.company.com/pricing | 1 | 0 | 1 |

The result index follows the order of appearance in the request. The block range is identical in both rows because each result holds exactly one text block.